**My agent framework keeps only the tool calls from each Claude response, then appends the results. Thinking blocks are optional extras, yes?**

They're required at that step. On the Claude Messages API, a request that returns tool results has to carry the thinking blocks too, so a framework that saves only the tool calls is discarding something the loop needs. A thinking block holds a summary or no text, plus a signature, which is an encrypted copy of the full reasoning that Claude can pick up later.

Append the complete response content as the assistant turn:

```python
messages.append({"role": "assistant", "content": response.content})
```

Then add your tool results. Don't rewrite, trim or filter the blocks. A block whose `thinking` field is an empty string goes back as well, exactly as it arrived.